An operations manager at a utility proposes testing whether a decades-old invoicing program still computes totals correctly. The room goes quiet. Everyone agrees the program needs replacing someday, and nobody wants to touch it, because it works.

Anthropic's Code Modernization Playbook describes this reaction as a culture of fear around touching "working" systems. The guide says the definition of "working" often means "we're afraid to verify if it actually works correctly." It traces the fear to lost documentation and to original designers who have moved on, which leaves code that few people can modify safely. According to the playbook, the paralysis shows up as risk-averse behavior: teams know change is necessary but fear the potential consequences of attempting it. The outcome it describes is a status quo that becomes increasingly untenable.